To get the output of a Message Batch from the Claude API, you need only one value in the URL path, which is the batch's ID. Insert that string where `message_batch_id` appears, add `/results` after it, and send a GET request. The API answers by streaming a `.jsonl` file that contains the batch's results. This operation, part of the beta API reference for Message Batches, is named Retrieve Message Batch results.

```
GET /v1/messages/batches/{message_batch_id}/results
```